After a week online, a tabletop-miniature painting guide has built a fresh AI agent for every question that a visitor submitted, all with identical settings. The Ruby handler defines the agent and starts the conversation in the same method.

With Claude Managed Agents, an agent persists after it is created, so rebuilding it per request is a mistake. The app calls `client.beta.agents.create` once, stores the returned ID and passes that ID to every later `client.beta.sessions.create`. In production, the create call belongs in setup and stays out of the request path. The handler shrinks to this:

```ruby
session = client.beta.sessions.create(
  agent: stored_agent_id,
  environment_id: stored_environment_id,
  async_tools: {type: "enabled"},
  title: "Painting question"
)
```

Both variables hold IDs that the app saved during setup. The recommended setup method is to define agents and environments as version-controlled files and sync them with `ant apply`.